**Q: 5-minute or 1-hour prompt cache for the Claude API? What's the catch with the longer one?**

The catch is price: the 1-hour duration has a higher cache write price than the 5-minute duration, which is the default.

Before paying more, look at how often your cached content is used. Under the 5-minute default, each use of the cached content refreshes the lifetime at no extra cost, so a prefix that is reused every couple of minutes keeps getting renewed. The 1-hour lifetime suits content whose uses are further apart than five minutes, such as a user who returns to a conversation after a 20-minute break. Those two durations are the lifetimes that Claude's prompt cache offers.